At a bicycle shop, the owner's nephew maintains the chat assistant. Since he gave the main assistant direct access to order lookups, it occasionally answers shipping questions itself, with thinner answers than the shipping specialist used to give. Anthropic's single-agent-loop-kit describes this effect. Folding a subagent, which means turning it into a skill and tools in the main agent, gives the main agent tools that subagents still in place may also start from. With a lookup in hand, the main agent can answer a neighbouring domain's question itself, from less than the subagent would have gathered, and stop delegating. The symptom can be faint. In the kit's own example run it showed up as one rep, a single repeated run of a task, failing out of several. This is why the kit's fold step says to read the neighbours' tasks and not only the folded domain's.